A local MCP server that works with files needs to know which directories it may use. One option is fixing a root from a config environment variable:

```typescript
const ROOT = (process.env.ROOT_DIR ?? join(homedir(), "Documents"));
```

Before settling on that, Anthropic's build-mcpb skill, in the mcp-server-dev plugin, recommends finding out whether the host supports the mechanism native to the MCP spec for obtaining user-approved directories. That mechanism is `roots/list`.